A video-subtitling firm manages its own encryption key and wants to register it with its Anthropic organization as part of a shell-based setup routine. The engineer looks for an `ant beta:organization` command for it and comes up empty.

Customer-managed encryption keys (CMEK) appear in Claude Platform's Admin API as external keys, at `/v1/organizations/external_keys`. No `ant` CLI command is listed for them, so this step belongs in an SDK or in raw HTTP. In the Python SDK (releases from August 26, 2026 on), `client.beta.organization.external_keys` has `create`, to register the key, and `validate`, to check it. TypeScript spells the accessor `externalKeys`.

A curl request to that path also needs an `anthropic-version` header, for example `2026-10-21`. Attaching the registered key to a workspace is a separate step, done as a workspace update with `external_key_id`.